How I Slackbot is a company-wide, public-by-default channel at Salesforce where employees share skills, debugging tips and workflow tricks. By the count of Slack's Jaime DeLanghe, it has thousands of members, and a trick from a sales process posted there can end up reshaping an engineering process. Anthropic's article on Slack's human-agent teams recommends setting up such a show-and-tell channel, since the fastest way to learn a new way of working is to watch a teammate do it.